**Q: What's the difference between `capability_access_all_ga` and plain `capability_access_all`?**

The `_ga` version is narrower. Both are blanket actions you may see on `organization` rows from the Claude API's List RBAC Role Permissions endpoint (beta, Claude Enterprise only). `capability_access_all` grants all product-feature entitlements apart from `inference_hooks_inspection`, which needs its own row. `capability_access_all_ga` takes that same set and keeps only the entitlements for stable features. The subset is whatever it is at permission-check time, the moment the permission is evaluated, so don't treat it as a list fixed when the role was set up. The two modes share one limit: neither grants model-access entitlements.